**When Claude Code re-sends requests that were healthy**

Healthy streaming requests can be aborted and re-sent by Claude Code if its first-byte deadline, the cap on the first attempt's wait for response headers, is shorter than a Claude apps gateway's slowest time to first byte. Pick a deadline that exceeds that time and express it in milliseconds as a positive whole number, such as 60000 for one minute. Either a developer's shell or the `env` block of a gateway policy can carry it, and developers need Claude Code v2.1.307 or later. In a shell, the variable looks like this:

```bash
export CLAUDE_STREAM_FIRST_BYTE_TIMEOUT_MS=60000
```